**Q: I teach middle school and someone mentioned a Claude add-on for education standards. What is it called, and what does it actually cover?**

That is most likely Learning Commons, a plugin listed in the Claude marketplace. Its listing sums up the scope as "K-12 standards, skills, and learning progressions," so middle school falls within the grades it addresses. A learning progression is the way learning builds from one standard or skill to the next.

The listing lives at claude.com/marketplace/plugins/learning-commons-knowledge-graph, and it has an "Add to Claude" link for connecting the plugin. According to the listing, once Learning Commons is connected you can work with state academic standards, break them into smaller learning components, and follow their progressions.